Compare two prompts sent to `claude-opus-5-6` through the Claude API with page retrieval enabled. The first asks for REST API design best practices in general, and Claude replies without retrieving anything. The second supplies an article's URL and asks for a summary, and Claude goes out to get that article. What separates them is whether a specific page or document is referenced. This is the rule that governs calls to the web fetch tool (`web_fetch`), the server tool that retrieves webpages and PDFs.